**Decision guide: is a DMCA counter-notice the right move?**

The takedown skill in Anthropic's ip-legal plugin (claude-for-legal repository) has Claude confirm four predicates, or preconditions, before it drafts a §512(g)(3) counter-notice. They work as a series of questions.

*Why did the content come down?* The removal must have been a response to a §512 notice. A terms-of-service action by the host does not satisfy the predicate.

*Do you believe in good faith that the removal was a mistake or misidentification?* The skill identifies this as the statutory test. A license, fair use, the absence of actual infringement, or a sender who doesn't own the work can each support the belief.

*Are you prepared to consent to federal court jurisdiction?* The predicate places it in the original sender's district, with a subscriber outside the US designating one. The skill's pre-delivery warning spells out the stakes. If the claimant files suit within 10–14 business days after the counter-notice, the content stays down pending the suit (17 U.S.C. §512(g)(2)(C)). Without a suit in that window, the host must restore the content within 14 business days of the counter-notice.

*Was the decision deliberate?* It should not be made in reaction or without attorney input.

A non-lawyer gets an extra prompt. Claude is told to ask whether a licensed attorney, solicitor, barrister or other authorised legal professional has reviewed the matter, to say that this step needs licensed professional judgment rather than Claude's review, and to generate a one-page brief for that conversation. Referral options include a professional regulator's referral service (such as a US state bar), law school IP clinics and the ABA IP section (US).